**Q: If `stop_reason` is `pause_turn`, the turn is resumable by definition, isn't it? Same for `max_tokens`?**

Not by definition. With Resumable Messages, a beta feature of the Claude API that you enable with the `resumption-2026-10-08` header, the API can pause at `max_tokens`, `server_timeout` or `pause_turn` and return a resumption token, but those stops don't guarantee one. What makes a response resumable is `stop_details.resumption` with the type `available`.

When one of those three stops comes back without that token, there is nothing to send, so your client can't resume. It handles the response by its `stop_reason` instead, following the Resumable Messages stop-reason rules. The same goes for `tool_use`, `refusal` and `model_context_window_exceeded`. Check for the token first, and branch on `stop_reason` second.